The developers of a museum audio-guide app want their rules for writing exhibit scripts to live beside the app's code, where edits go through ordinary commits. At present they copy the rules into a prompt by hand.

Claude Managed Agents can load such rules from GitHub as skills, which are instruction folders that the agent uses when a task calls for them. Each skill gets its own directory at the repository root:

```
.claude/skills/exhibit-scripts/SKILL.md
```

The file follows the same `SKILL.md` format as an uploaded custom skill. A session then mounts the repository through a `github_repository` resource, and the platform scans `.claude/skills` at session start. This requires a cloud sandbox, as self-hosted sandboxes don't support that resource.

These files become agent instructions with no review step by the platform. Anyone who can commit can change them, so the team should mount only repositories it trusts.